**How can I tell whether a connector came from the directory or was a custom one?**

Read `installation_source` on the `BetaConnector` object, the representation of a remote MCP server that your organization has added. Its value is `directory` exactly when `directory_connector` is set, so either field tells you whether the connector has a directory origin. Another value of `installation_source` is `custom`. Both fields appear in the response of `GET /v1/organizations/connectors/{connector_id}`, the Get Connector endpoint. That endpoint is part of the Claude API's Connectors API, which is in beta, limited to Claude Enterprise organizations, and called with the header `anthropic-beta: ce-connectors-2026-09-16`.